Claude has auth types, review criteria and limits that go beyond the generic Model Context Protocol (MCP) spec, so advice based on the spec alone may miss Claude's actual constraints. The full export of the Claude connector docs is available at `https://claude.com/docs/llms-full.txt`. Fetching that file is a step Claude is told to take ahead of any answers or scaffolding by `build-mcp-server`, the entry-point skill of the mcp-server-dev plugin in Anthropic's claude-plugins-official repository.